Anthropic's Customer Support plugin can be connected to a knowledge base and to a project tracker through the user's Claude settings. Here the knowledge base is the team's wiki, and adding it provides internal documentation and existing KB (knowledge base) articles. The project tracker is the team's issue tracker, and adding it provides bug reports and feature requests. The plugin is hosted in the knowledge-work-plugins GitHub repository.